"We gave it 10,000 tokens to reason with, so what's the equivalent now?" asks a developer porting a crossword-clue generator from Claude Opus 4.1 to Claude Opus 5.6.

Translating a `budget_tokens` value is the wrong approach. Claude Opus 5.6 returns a 400 error for thinking budgets, and its control is the effort level, a setting for how much the model thinks. The developer should change the thinking type to `"adaptive"` and begin at `medium`. In the Python SDK:

```python
client.messages.create(
    model="claude-opus-5-6",
    max_tokens=16000,
    thinking={"type": "adaptive"},
    output_config={"effort": "medium"},
    messages=[{"role": "user", "content": "Write a clue for LANTERN."}],
)
```

The other levels are `"max"`, `"xhigh"`, `"high"` and `"low"`. The way to choose among them is to run several levels on the app's own tasks, here a set of real puzzle words, and compare the clues. The same steps apply when starting from Claude Opus 4.6 or 4.5.